Only 3.8% of a quarter's income appeared in the QuickBooks product report on the example ledger used by Anthropic's Small Business plugin: USD 36,587.65 of Wholesale Coffee sales against USD 971,794.04 on the profit-and-loss statement for that quarter. The response gave no warning of the gap. It even displayed `100.0%`, because that percentage counts the returned rows and not the whole business. The plugin's QuickBooks report traps file documents this in Trap 5, and the misleading field is `% of Sales`.